**What is RAINN, and who actually answers when someone contacts its hotline?**

RAINN stands for the Rape, Abuse & Incest National Network. For over 30 years it has connected survivors of sexual violence with confidential support through its National Sexual Assault Hotline and its online services. The people who staff the hotline are RAINN support specialists, whom CTO William Bondurant described in an Anthropic customer Q&A as highly trained, trauma-informed professionals. They provide crisis intervention and support that is free, confidential and available 24/7. The service covers survivors themselves and also their loved ones.